# The Inbox as Trigger Surface in Anthropic's Small Business Plugin

Anthropic's Small Business plugin, published in the GitHub repository anthropics/knowledge-work-plugins, gives Claude a collection of skills for running a small company. One of them, inbox-manager, triages the owner's email, and it also serves as the trigger surface for the rest of the plugin. Its handoffs reference gives the reasoning: most business events first show up in the inbox. A bill, a new lead, a scheduling request and a customer complaint each arrive as an email before they exist anywhere else, so the skill that reads the mail is the one positioned to start work in other skills. Passing an item on in this way is called a handoff.

Three of the destinations deal with money and paperwork. A vendor bill, invoice or statement, or a receipt over the owner's threshold, goes to `ap-processor`. That skill extracts the line items, codes them, stages the entry and proposes a payment run, which needs its own separate approval. When a customer writes back about an overdue invoice, the message goes to `invoice-chase`, which owns both the collection thread and the payment arrangement. An email with a contract, NDA, MSA or other agreement attached goes to `contract-review`, which flags non-standard terms and produces a redline, meaning a marked-up version of the document.

Routing covers only the defined categories. An email that fits none of them is not pushed toward the nearest skill. It remains with inbox-manager and is triaged in the normal way.